When an app posts through someone's Slack account, or when Claude's answer from that person's own session reaches another session, the content can look like something the person wrote. Remote session transcripts from the Compliance API for Claude Enterprise can label both kinds as `user` messages. Finding no `delivery` object (the marker of how a message arrived in Claude Tag) is therefore insufficient evidence that a `user` message came from a person.